**My last company used Claude Console and we dropped admins via the Admin API. Same thing on Claude Enterprise, right?**

No, Claude Enterprise differs here. In a Claude Enterprise organization, organization admins can't be removed through the Admin API. Remove them in claude.ai organization settings at https://claude.ai/admin-settings. What you remember holds for Claude Console organizations, where removing an admin through the API works with the right credential, although a few organizations get a 400 error with any credential. Your Enterprise organization can still call the Admin API's members and invites endpoints using an Enterprise Admin API key created in claude.ai, but plan for admin removal to happen in the claude.ai settings rather than in your script.